Developers moving fast mode traffic from Claude Opus 5.5 to Claude Fable 5.2 have no beta header to add. Fast mode, which Claude API requests select with `speed: "fast"`, runs on Claude Fable 5.2 without one. If an existing client already attaches a fast mode header, Claude API requests still succeed with it, so removal is optional there. The header in question is `fast-mode-2026-02-01`.